**Q: Common Room ROI segment saved through Claude. How do I know everything went in?**

Claude is instructed to tell you. The roi-attribution skill in Common Room's partner-built plugin ties rep activity to Salesforce outcomes and can save the attributed accounts as a segment of organizations. Once Claude has populated that segment with `commonroom_update_object`, the skill has it report what was added and anything that was rejected, giving the reason for each rejection. You also saw the segment's name and count when Claude asked permission to create it, so you can compare that count with the number reported as added.